A sales development rep named Tobias counts the browser tabs he has open by mid-morning: one for searching companies, one for looking up people, one for his outreach campaign. He copies names between them by hand and wonders whether the steps could run as one job.

The Apollo plugin for Claude offers 3 pre-built skills aimed at that problem. The first is contact enrichment, which fills in details about a person. The second is ICP-driven prospecting, where ICP stands for ideal customer profile. The third is one-shot sequence loading, which places contacts into an outreach sequence.

Each skill chains multiple Apollo APIs into a complete sales workflow, so one request covers several Apollo calls. The plugin's marketplace listing says these workflows involve "no manual steps, no tab switching," which is the listing's own claim about the work Tobias does by hand.